**Taking inventory of old scaffolding after adopting Claude Fable 5**

Scaffolding is everything built around a model: instructions, tools, guardrails, and orchestration code. Claude Fable 5 is generally more capable than prior models on almost all tasks and has several behavioral differences from Claude Opus 4.8, so some scaffolding might need updating and some might no longer be needed. The inventory below walks through a sample QA agent that inspects a web application.

**Item 1: instructions that compensate for misread screenshots.**
Re-test them. Relative to Claude Opus 4.8, Claude Fable 5 interprets web applications, detailed screenshots, and dense technical images with substantially higher accuracy, and it often spends fewer output tokens doing so.

**Item 2: bash and crop tools.**
These remain useful. Claude Fable 5 is trained to use them when an image is flipped, blurry, or noisy.

**Item 3: a rule that keeps subagents from running in parallel.**
Re-evaluate it. A subagent is a helper agent that receives part of the job, and Claude Fable 5 is significantly more dependable than Claude Opus 4.8 at dispatching parallel subagents and sustaining them. It also reliably manages ongoing communication with long-running subagents and with peer agents.

**Item 4: a fixed thinking budget.**
This setting has no place on the new model. Extended thinking budgets do not exist on Claude Fable 5, adaptive thinking is the one available type, and thinking output arrives summarized only. Claude Mythos 5 works the same way in all three respects, and the same prompting and scaffolding patterns cover both models.

Record the result for each item as keep, revise, or remove.